Every laptop at a pottery-supply web shop sends coding-assistant requests through a shared relay server that tallies spend per engineer. The company uses its own encryption key on Claude Platform, and the lead developer wonders whether the operational data that Claude Code reports about itself is protected by that key too.

In this setup it isn't. When Claude Code connects through an LLM gateway or proxy, meaning a custom `ANTHROPIC_BASE_URL` is set, customer-managed encryption keys (CMEK) do not apply to Claude Code's operational telemetry. The relay server is such a proxy.

If she prefers that the telemetry stop, she can disable it by giving the `DISABLE_TELEMETRY` environment variable the value `1` wherever Claude Code runs:

```bash
export DISABLE_TELEMETRY=1
```